Two request paths exist in a zoning-research portal for architects. The older one continues interrupted web searches without trouble, while the newer one, which has a beta option turned on, sometimes gets a 400 error from identical continuation code.

The option is Resumable Messages, a beta feature of the Claude API, and it changes how a paused turn is picked up. A response with `stop_reason: "pause_turn"` signals that the API paused its server-side loop of tool calls during a long-running turn. If the request enabled Resumable Messages, that response is continued with its resumption token. A continuation request that enables the feature and has no token can return a 400 error.

The newer path needs to keep the token from the paused response and supply it when continuing. The older path keeps passing the paused response back as-is with the same tools.